Homeowners using a solar-installer's customer portal rarely get through the warranty booklet, so the portal's Ruby developer wants Claude to produce a short overview. The booklet is already uploaded. The open question is whether the file and the request for a summary travel in separate messages.

They go in the same one. In a Messages API call from the Anthropic Ruby SDK, a user message's `content` can be an array of blocks. One block points at the stored file from the Claude Files API, and a second block holds the instruction:

```ruby
message = client.messages.create(
  model: :"claude-opus-5-6",
  max_tokens: 16000,
  messages: [{
    role: "user",
    content: [
      { type: "document", source: { type: "file", file_id: file.id } },
      { type: "text", text: "Summarize this document." }
    ]
  }]
)
```

Here `file` is what `client.files.upload` returned. The Files API needs no beta header with SDK 1.64.0 or later.